For a new email template, a newsletter or an announcement, a user may want every part delivered at once: subject, preheader, copy, responsive HTML that can be downloaded, and a plain text version. The Claude marketplace plugin Email Design & Copy - Automations.app builds that full branded email from a website URL, with a brand kit as an optional extra input, through its `design-email` skill.